# A pairing session on porting compaction to bedrock-runtime

Two engineers are moving a coding assistant from the Claude API to Amazon Bedrock (bedrock-runtime). The assistant uses background compaction, where a summary of older messages is requested while the chat carries on.

**Priya:** Our Python calls pass `betas=["compact-2026-09-04"]`. Why is that needed at all?

**Tomás:** Background compaction is in beta on select models, and that is its required beta header. Beta headers are how you reach experimental features and new model capabilities before they enter the standard API.

**Priya:** Does it travel the same way on bedrock-runtime?

**Tomás:** No. There the feature is available through the InvokeModel API, and you send the beta in the request body.

**Priya:** We run Claude Sonnet 4.6. Is it covered?

**Tomás:** Yes. The bedrock-runtime list has Claude Fable 5.2, 5.1 and 5, Mythos 5.2 and 5.1, Opus 5.6, 5.5, 5, 4.8, 4.7 and 4.6, Sonnet 5.6, 5.5, 5 and 4.6, and Haiku 5.5.

**Priya:** And the platform called simply Amazon Bedrock?

**Tomás:** That one has its own list, without Sonnet 4.6. Fable 5.2, Mythos 5.2, Opus 5.6, Opus 4.6 and Sonnet 5.6 are also on bedrock-runtime's list and absent from Amazon Bedrock's. Mythos 5 is the reverse case, listed on Amazon Bedrock and not on bedrock-runtime.

**Priya:** Suppose we want a model that avoids this check on the next move.

**Tomás:** Six are listed for the beta everywhere: Claude Opus 5.5, Opus 5, Opus 4.8, Sonnet 5.5, Sonnet 5 and Haiku 5.5. That covers the Claude API, both Bedrock routes, Claude Platform on AWS, Claude Models on Google Cloud (Google managed), and Microsoft Foundry hosted on Anthropic or on Azure.

**Priya:** Then I'll evaluate Sonnet 5.5 and Sonnet 5 as replacements.